`builtinToolPolicy` decides what happens to a shell command that gets no verdict from the Manual mode review, the provider-side check of Claude tab sessions in Claude Desktop 19.39161.1 or later on Claude Models on Google Cloud (Anthropic managed). By default the command runs, although Claude can refuse it if the request's content prevented the review, for instance because the request was too long. With `Bash` set to `"ask"`, Claude asks the user first. A command that the review flags is handled differently: it doesn't run, and Claude doesn't ask the user.